An infrastructure engineer is building a go-between service so that her company's internal passwords and keys are handled more safely, and she wonders whether a tool meant to improve security could itself open a hole. Anthropic described such a case when it announced automated security reviews in Claude Code on August 6, 2025. One of its engineers had built a proxy system to enable secure management of internal credentials. The security review GitHub action for Claude Code automatically flagged that this proxy was vulnerable to SSRF attacks, and Anthropic said it promptly fixed the issue. The flag came automatically, since the action analyzes pull requests when they are opened. For the engineer, configuring that action means her own proxy's pull requests would receive the same automatic analysis.